Three people at one company want help with office files. An operations assistant needs spreadsheets, slides and PDFs produced. A finance analyst wants a dashboard of portfolio performance. A process manager wants Claude to follow the company's own way of doing a recurring job.

Skills fit all three, and the Claude Cookbook at platform.claude.com/cookbook has three Skills recipes from October 2025. For the assistant, "Introduction to Claude Skills" covers creating documents, analyzing data, and automating workflows with Claude's Excel, PowerPoint, and PDF skills. The analyst should open "Claude Skills for financial applications", which builds financial dashboards and portfolio analytics with those same skills. The manager's need is met by "Building custom Skills for Claude", which shows how to create, deploy, and manage custom skills that extend Claude with specialized organizational workflows.